**Briefing: "How the Claude Code team does code review"**

**The event.** Anthropic scheduled a webinar titled "How the Claude Code team does code review" for November 18, 2026, from 12:00 to 1:00 PM PT. The speaker named for it was Morgan Westlee Lunt, a PM on Claude Code. As announced, the hour was to cover each layer of the review process, the places where humans stay in the loop, and how other teams can adopt the same practices.

**The problem.** A pull request is a proposed code change submitted for review before it is merged. The webinar's description opens with the claim that motivates the session: "When agents write the code, pull requests pile up faster than anyone can read them."

**The reported result.** A revert undoes a change that was already merged. Anthropic's description of the webinar says the company cut its revert rate by more than 40% even as merged pull requests more than doubled. In that account, most of the reading moved to machines, and human attention was focused where the risk is. Both figures are Anthropic's own claims about its own code review.

**The measurement topic.** One of the listed lessons was how to measure human review time, with revert and incident rates serving as the guardrail. The revert rate therefore appears twice in the announcement: once as the number Anthropic says it reduced, and once as one of the two rates that act as a check when a team measures the time people spend reviewing.